Gustavo administers a shared setup for his team's Claude Code cloud sessions. On Monday he allowed one more network host, and the next session ran through all the installs again. On Thursday it happened once more, though nobody had touched anything, and he suspects a fault.

Both reruns match how environment caching works. A cloud environment's setup script, the Bash script that runs before Claude Code launches, is normally skipped because later sessions start from a filesystem snapshot. The script runs again to rebuild that cache in cases such as these:

- Someone changes the environment's setup script.
- Someone changes the allowed network hosts.
- The cache expires, which happens after roughly two days.

Monday's rerun fits the host change, and Thursday's fits expiry. Gustavo doesn't manage snapshots himself, but setup must complete within roughly five minutes for the environment to be cached.